`/commercial-legal:matter-workspace list` is a subcommand of the matter-workspace skill in the commercial-legal plugin (GitHub repository anthropics/claude-for-legal). A matter workspace holds the context of one client or engagement. The subcommand enumerates `matters/*/matter.md`, reads each file's front-matter or first few lines to extract the status, and prints a table with this header:

```markdown
| Slug | Client | Matter type | Status | Opened | Active |
|---|---|---|---|---|---|
```

The currently active matter is marked with `*`. If any matters exist in `_archived/*`, they are shown under a separate "Archived" heading.